# Changing a Claude conversation after it has started

Claude Platform has three related features for adjusting a Messages API conversation partway through. They share one model list but differ in release status.

**Mid-conversation system messages** are system messages placed later in a conversation instead of only at its start. They are generally available (GA) on the Claude API, Claude Platform on AWS, Amazon Bedrock, Google Cloud Vertex AI and Microsoft Foundry. These models support them:

- Claude Opus 4.8, 5, 5.5 and 5.6
- Claude Fable 5, 5.1 and 5.2
- Claude Mythos 5, 5.1 and 5.2
- Claude Sonnet 5.5 and 5.6
- Claude Haiku 5.5

Claude Sonnet 5 is not supported. Bedrock also narrows the list according to the API in use. InvokeModel leaves out ARN-versioned models and older Mythos models, and Converse accepts no mid-conversation system messages on any model.

**Turn-scoped system messages** use `clear_at`. They are in beta on the same five platforms and the same models, under `mid-conversation-system-clear-at-2026-08-21`. On Bedrock and Vertex AI, that value is passed as a beta.

**Mid-conversation tool changes** alter the tools available during a conversation. This feature is also in beta on all five platforms with the same model list, and it has two betas:

| Beta | Kind of change | Platform condition |
|---|---|---|
| `mid-conversation-tool-changes-2026-07-01` | By reference | The beta for changes by reference |
| `inline-tools-2026-09-15` | By value or by reference | Claude API, Claude Platform on AWS, Claude Models on Google Cloud (Anthropic managed), Microsoft Foundry |

According to the docs, Bedrock's InvokeModel API does not carry tool changes, and Claude Fable 5.2 and Claude Mythos 5.2 are not listed for them on Bedrock. Claude Models on Google Cloud (Anthropic managed) is operated by Anthropic and is a different platform from Vertex AI.